One team's application keeps answering, a second team's goes quiet, and a third team's extra usage is simply billed. All three have reached the same point in their billing cycle. The first Claude Console organization holds purchased credits, so Claude API requests continue on those. The second has nothing left, so requests stop until next month's credits come in. The third is invoiced through Anthropic sales and is billed as usual for the overage. The shared event is using up the API credits included with a Claude Max, Ultra, or Team plan.